**Serving `tasks/get` on an MCP server**

`tasks/get` is the polling request in MCP Tasks, the Model Context Protocol extension for long-running operations. A server handling it returns the task's current state on each poll. Two terminal statuses add a field to the response: a `completed` task includes `result`, the final output, and a `failed` task includes `error`, the details of the JSON-RPC error.